**Leads and findings in a preserved thinking migration**

On Claude API models with preserved thinking (Claude Fable 5.2 and 5.1, Claude Mythos 5.2 and 5.1, Opus 5.5+, Sonnet 5.5+ and Claude Haiku 5.5), the `signature` of each `thinking` block records the `system` prompt, the `tools` and the messages that came before it. Editing any of that content in a later request invalidates the reasoning after the edit. A migration therefore includes a code review, and the review separates two kinds of evidence.

A *lead* is a place in the code that looks like an edit. This command produces leads:

```text
python3 shared/preserved-thinking-migration/prefix_diff.py --scan path/to/repo
```

The output is a list of `file:line` locations grouped by cause. For prompts and tools, the causes include timestamps and environment reads inside prompt builders, an opening message rebuilt from state, and tool lists mutated after the session has started. The matching is done by regex, so a hit shows only that the text resembles a known mistake.

A *finding* is a lead that someone has read and then confirmed, either with the API's response or with the pair diff, which compares consecutive captured requests:

```text
python3 shared/preserved-thinking-migration/prefix_diff.py captures/conversation-0001.jsonl
```

Only findings go in the report.

The distinction also works in the other direction. An application can always phrase an edit in a way no pattern anticipates, so zero leads is not evidence of compliance. The pair diff is the instrument that detects edits, and the scan supplies a reading list at most.

This is why the two halves of the review have different status. Running the scan is optional. Reading by hand the places where edits hide (prompt assembly, tool declaration, history management, injection, modes, tools listed in the prompt, persistence, thinking handling and sessions) is mandatory, whether the scan printed fifty lines or none.